**Seven kinds of event parameters for a Managed Agents session**

Seven kinds of event parameters can be sent to a session in the beta Claude Managed Agents API. Among them are `BetaManagedAgentsUserMessageEventParams` for a user message, `BetaManagedAgentsUserInterruptEventParams` for a user interrupt and `BetaManagedAgentsUserToolConfirmationEventParams` for a user tool confirmation, with four others completing the set. All seven are gathered into one union type, which the API names `BetaManagedAgentsEventParams`.